**Q: I'm skeptical that rewording one sentence changes anything measurable. Are there actual numbers behind the advice to make a Claude prompt's first line clear and direct?**

There are numbers for one worked example. In the meal plan exercise of Anthropic's "Building with the Claude API" course, the prompt originally asked "What should this person eat?" The opening line was restructured into a clear and direct instruction: "Generate a one-day meal plan for an athlete that meets their dietary restrictions." The evaluation score, the number used in that example to rate the prompt's performance, rose from 2.32 to 3.92. Restructuring that opening line was the only change. Those two figures belong to the course's meal plan example specifically.